Order-related, service request and account management appear among the example intent categories (labels for a customer's purpose) used to route support tickets with Claude. Order-related covers order status inquiries, shipping information, returns and exchanges, and order modifications. Service request takes in installation assistance, upgrade requests, maintenance scheduling and service cancellation. Account management holds password reset, account access issues, billing inquiries and subscription changes.